Farah, a desktop engineer at a hotel group, wrote a small program that hands a vendor's app secret to Claude Desktop. Her draft prints a friendly banner, then the bare secret, and she expects it to run once at setup.

That draft doesn't meet the rules for a client secret helper script, the on-device script whose path goes in the **Client secret helper script** field of a Claude Desktop managed MCP server. The script must print exactly one JSON object on stdout:

```json
{"clientSecret": "…"}
```

It must also exit with code `0` within 30 seconds. Farah removes the banner and wraps the secret in that object. The script doesn't run just once: Claude Desktop runs it each time the server connects or refreshes its sign-in in the background, so it has to stay installed on every device.